**Q: I take it srt's startup network check on Windows aborts whenever any test connection gets through?**

Not for every one. The probe that `initialize()` runs in Anthropic Sandbox Runtime (srt) on Windows (alpha) refuses to start if connects under the sandbox account's own token or its lowered-integrity copies get out. It also connects while impersonating the anonymous token and under a deny-only copy of its token. Those two are not fenced, and srt reports them rather than refusing to start.

With loopback open (an install made with `--allow-loopback`), the connects that must be blocked are aimed at the single loopback port that stays blocked. One extra connect, to a loopback listener that the library binds for the probe, must succeed.